**Getting a refused archive or delete to go through**

When a self-hosted Claude Managed Agents server rejects an archive or delete of a session, the fix is to pause that session's agent, wait for it to reach `paused`, and retry. Choosing an interrupt of the session instead carries a risk: a queued message can get answered by the agent again. Two session states lead to such refusals. An archive can be rejected for an `idle` session that has a message queued, and both operations are rejected for a session that is `running`.